# GPU Memory Versus System RAM in scvi-tools

The troubleshooting guide for the scvi-tools skill in Anthropic's bio-research plugin treats running out of GPU memory and running out of system RAM as separate problems.

| | CUDA out of memory | Memory error with large datasets |
|---|---|---|
| Cause | Model or batch doesn't fit in GPU memory | Dataset too large for system RAM |
| First fix listed | Batch size 64 instead of the default 128 | Random subsample for initial exploration |
| Other fixes | Smaller model, fewer genes, clear cache, CPU | Backed mode, fewer genes |

The GPU fixes are meant to be tried in sequence, with CPU training as the last option:

```python
model.train(batch_size=64)
model = scvi.model.SCVI(adata, n_latent=10, n_layers=1)
sc.pp.highly_variable_genes(adata, n_top_genes=1500)
adata = adata[:, adata.var['highly_variable']].copy()
torch.cuda.empty_cache()
model.train(accelerator="cpu")
```

For RAM, the guide draws 50,000 random cells for a first look, opens the file in AnnData's backed mode, and cuts the gene count aggressively:

```python
adata_sample = adata[np.random.choice(adata.n_obs, 50000, replace=False)].copy()
adata = sc.read_h5ad("large_data.h5ad", backed='r')
adata = adata[:, adata.var['highly_variable']].copy()
```

Restricting the data to highly variable genes is the one remedy that appears on both lists.

Dataset size also governs how sparse matrix errors are fixed. Those errors arise from an incompatible sparse format or from a dense array being expected. Converting `adata.X` with scipy's `csr_matrix(adata.X)` gives CSR, which the guide calls the most compatible format. A dense conversion with `adata.X.toarray()` is suggested only for small data, where the number of cells times the number of genes, `adata.n_obs * adata.n_vars`, is below `1e8`.